# Decision Guide: Does the Claude Files API Fit, and How Is the File Attached?

The Claude Files API stores uploaded files and identifies each with a `file_id`. Four questions settle whether to use it and how.

**Which platform hosts the application?** The feature is stable on the Claude API, on Claude Platform on AWS, on Claude Models on Google Cloud (Anthropic managed), and on Microsoft Foundry (hosted on Anthropic).

**How long are files kept?** A file stays in storage until someone explicitly deletes it or its configured expiration arrives. The Files API is not eligible for zero data retention (ZDR).

**Which product receives the file?** The mechanism differs between the two products:

| Product | Ways to use an uploaded file |
| --- | --- |
| Messages API | Put the `file_id` in a `document`, `image` or `container_upload` content block. |
| Managed Agents | Mount the file in the session's sandbox, or refer to its `file_id` in a `user.message` event. |

For a photo sent through the Messages API, the block looks like this:

```json
{
  "type": "image",
  "source": {
    "type": "file",
    "file_id": "file_011CPMxVD3fHLUhvTqtsQA5w"
  }
}
```

**Does the chosen model handle this file type?** In a Messages request, a `file_id` reference works with any model that supports the type of file behind it. All current Claude models accept images, so the block above needs no further model check. For PDFs, and for other file types used with the code execution tool, model support is documented with those features and should be confirmed there.